**Ship both model edits together**

If a deployment updates the main model to `claude-fable-5-2` today and plans to revisit tool settings later, some requests will fail with a 400 error in between. The affected ones name a second model that gives advice to the first, such as Claude Opus 5 or Claude Fable 5.1. That second `model` value must become `claude-mythos-5-2` or `claude-fable-5-2` at the moment the main model, called the executor, changes. This applies to any request that uses the advisor tool, a beta feature.